**Acceptance test plan: Claude API tracing for a Python service on the Anthropic SDK**

*Scope.* The service is accepted when spans from the Claude API reach our OpenTelemetry destination (the OTLP endpoint that the API exports to) and appear inside the service's own traces.

**Test 1: delivery.** In a workspace that the destination covers, send a Messages API request from playground or the service, or start a Managed Agents session. *Pass:* the **Delivery** column on the Console's OpenTelemetry settings page shows **Healthy**. Allow about a minute. On **Failing**, hover over the column and record the last error.

**Test 2: visibility.** Filter the observability platform on `service.name` = `claude-platform`. *Pass:* the request's spans are listed.

**Test 3: nesting.** With SDK tracing set up, run this against an existing Managed Agents `session`, using an Anthropic SDK `client`:

```python
from opentelemetry import trace

tracer = trace.get_tracer("my-service")

with tracer.start_as_current_span("summarize_issues"):
    client.beta.sessions.events.send(
        session.id,
        events=[
            {
                "type": "user.message",
                "content": [{"type": "text", "text": "Summarize the open issues"}],
            },
        ],
    )
```

*Pass:* one trace shows `summarize_issues` containing the SDK span, which contains the API span. *Precondition:* all three kinds of span go to the same observability platform.

**Test 4: propagation settings.** The SDK writes the W3C `traceparent` header with the service's propagator, and the header's sampled flag follows the service's sampler. Inspect the configuration. *Pass:* the W3C trace context propagator is present. A service that uses another propagator, such as B3, must add the W3C one as well.

*Out of scope.* Components that call the API with other clients connect their traces differently, by copying the current span's trace context into the request headers.